fal Agent edits and refines existing media in addition to generating new assets. fal's Claude Marketplace listing names four transformations under "Edit and refine assets": relighting, camera control, object removal and style transfer. The list ends with "and more," so those four are examples and not the complete set. fal Agent is a Claude-powered creative agent built on the fal generative media platform.